Server-managed settings are Claude Code settings that come from the Claude admin console. They are one of the controls a platform team sets up for an organization. The Claude Academy AI-native SDLC playbook puts them roughly third in its rollout order, after organization setup and the general settings reference with its precedence rules, and ahead of permissions.